**Which endpoint shows what our staging workspace is limited to?**

*New to this. We have separate Anthropic workspaces for staging and production, and I'd like to look up the rate limits for staging alone. I only have its workspace ID and an admin key.*

Those two things are enough. The Claude Admin API has a per-workspace endpoint, `GET /v1/organizations/workspaces/{id}/rate_limits`, where `{id}` is the workspace ID. In the Python SDK (releases from August 26, 2026 on), pass the ID to the accessor nested under `workspaces`:

```python
for limit in client.beta.organization.workspaces.rate_limits.list(workspace_id):
    print(limit)
```

The `ant` CLI command is `ant beta:organization:workspaces:rate-limits list`. Results are paginated like other list endpoints. On API version `2026-10-21`, the response carries `group.type` in place of the older `group_type` field.